**When the GitHub integration's page won't open or connect on Team or Enterprise**

You're on a Claude Team or Enterprise plan, you visit the GitHub integration's page at https://claude.ai/customize/connectors/integration-github, and it fails to open or won't let you connect your GitHub account. Contact a person who manages your organization's settings and ask them to turn GitHub on. The place where they do that is **Organization settings > Connectors** (https://claude.ai/admin-settings/connectors).